Respond to a compromised MCP tunnel is the procedure that a Claude Enterprise tunnel needs when a listed certificate authority (CA) stays unexplained after checking. It comes second. When nobody can account for a CA on the tunnel's page, you first work with an Owner through Revoke an unused certificate, which begins by ruling out an old CA that an install still serves. If that check doesn't explain the CA, carry out the compromise response too, whether or not the Owner has already revoked the CA.